The stop check in a Claude Managed Agents reconnect (beta) decides whether a C# client should read its new stream at all. It says stop in two cases. One is a session that is `terminated`. The other is a history whose newest status event is an idle with a stop reason other than `requires_action`, with neither a `user.message` nor a `user.define_outcome` event after it. In both cases the stream would send nothing that ends the client's loop.